In the Python SDK, `client.beta.dreams.create` submits a dream to Claude Managed Agents. A dream is an asynchronous job, in research preview on the Claude API, that produces a reorganized memory store from an existing store and past sessions. The returned object exposes its identifier as `dream.id`, which begins with `drm_`.

```python
dream = client.beta.dreams.create(
    inputs=[
        {"type": "memory_store", "memory_store_id": store_id},
        {"type": "sessions", "session_ids": [session_a, session_b]},
    ],
    model="claude-opus-5-6",
    instructions="Focus on coding-style preferences; ignore one-off debugging notes.",
)
print(dream.id)  # drm_01...
```